Before a shipping label is bought or insurance is added from a Claude conversation, the user is shown three details, namely the carrier, the service and the price, and is asked to confirm. The marketplace listing for the EasyPost plugin states that Claude does this. Either action results in a charge to the payment method held on the EasyPost account that the user connected through the plugin.